**When a Managed Agents custom tool call shows no permission decision**

Some custom tool calls in a Claude Managed Agents (beta) session show neither approval nor refusal. Events recorded before custom tools had a permission policy are one such case. Treating that silence as approval is unsafe, since the server might have rejected the call. The client holds off until the call's id appears in the `stop_reason.event_ids` field of a `session.status_idle` event, however long that takes, and does not run the tool if the id never appears. This applies to any `agent.custom_tool_use` event that lacks `evaluated_permission`.